**Can this operation run twice?**

That question comes first for any developer thinking of starting a backup attempt when a Claude API task is overdue. If doing the work two times is safe, the application can begin a second try at a deadline and accept the earlier finisher. If it is not safe, the approach is ruled out. The name for this deadline-triggered second attempt is a hedged request.